Next week's budget meeting requires Leila, a finance analyst at a furniture retailer, to bring something structured about the cloud products under consideration. She wonders whether she can get a report on what is recommended, how the options compare, or how one of them measures up.

Among the 11 tools of the AWS Marketplace plugin for Claude, three are report tools:

```
get_aws_marketplace_recommendations_report
get_aws_marketplace_comparisons_report
get_aws_marketplace_evaluation_report
```

Each name starts with `get_aws_marketplace_` and ends in `_report`, and the middle word gives the kind: recommendations, comparisons or evaluation. Those three kinds line up with Leila's three questions. They also fit what the plugin's Claude marketplace listing says it is for, which includes finding a solution on AWS Marketplace, comparing alternatives and evaluating cloud solutions. Note that the first two names use plural words, while `evaluation` is singular.